**Briefing: the Files API as the Claude Skills Cookbook uses it**

Documents produced by Claude's Skills are retrieved with the Files API, and the Claude Skills Cookbook in anthropics/claude-cookbooks gives a short account of how to call it from Python.

*Namespace.* According to the cookbook, the Files API is GA (generally available) in the Anthropic SDK 2.x. Its calls therefore sit on `client.files`. Code written against the older `client.beta.files` namespace still works.

*Credentials.* No separate key is needed, because the Files API accepts the same API key as the Messages API.

*Methods.* Four calls are shown: one downloads binary content, one retrieves metadata, one lists all files and one deletes a file.

```python
content = client.files.download(file_id="file_abc123...")

info = client.files.retrieve_metadata(file_id="file_abc123...")

files = client.files.list()
for file in files.data:
    print(f"{file.filename} - {file.created_at}")

client.files.delete(file_id="file_abc123...")
```

The listing is iterated through `files.data`, and each entry exposes `filename` and `created_at`.

*Storage.* Generated files are kept on Anthropic's servers only temporarily. The cookbook directs developers to save downloads to the local `outputs/` directory, which its project layout sets aside for generated files.

*Notebook behavior.* Every notebook in the cookbook ships with helper functions for downloading files. Overwriting is the default, so rerunning a cell replaces an existing file, and the cell output marks this with `[overwritten]`.